**Checking the key prefix after a 403**

A 403 Forbidden from a Claude Compliance API request for organizations, users, roles, groups, or settings can come from sending the wrong kind of key, and the prefix shows which kind was sent. A value starting `sk-ant-admin01-` is an Admin API key, which these endpoints refuse. The replacement comes from claude.ai, or from admin.claude.com for a parent organization enrolled in Centralized Management, and looks like `sk-ant-api01-...`. It is called a Compliance Access Key, and no other key type works here.